Amara, a designer working on a study app, notices that new users stare at an empty chat box and do not know how to begin. She wants a few one-click starting points and is looking for an existing interface to learn from.

Claude's interface offers one. Workflow buttons sit below the chat input and let users quickly start common tasks like writing, learning or coding. They illustrate the pattern behind prompts in MCP (Model Context Protocol): predefined workflows that the user, rather than Claude or the application, decides to trigger. Amara can ask her developers to define the app's starting points as prompts on their MCP server and present each one as a button that students click.